**Q: Planning our layout for Managed Agents on Google Cloud. One agent summarizes public webpages, and another holds credentials for our order system. Where do I draw the boundary between them: workspace or project?**

Draw it at the project. On Claude Models on Google Cloud (Anthropic managed), where Claude Managed Agents is in beta, access comes from Google Cloud IAM, and each IAM role reaches every workspace inside its Google Cloud project. Two workspaces in a shared project would both be covered by the same role.

Put the webpage summarizer in one Google Cloud project. Put the order-system agent in a second project, along with its vault, the Managed Agents resource that stores its credentials. The general rule is that vaults and workloads at different trust levels belong in different projects.